Existing members of a Claude Enterprise organization can be removed all at once if they are missing from the identity provider (IdP) directory, while everyone listed in that directory gets added. The action that causes this is switching the organization's provisioning mode to SCIM, which starts a manual sync straight away. Admins avoid unwanted removals by checking beforehand that every current member is in the IdP directory. They also need to let that first resync complete before they set up group mappings.